"The Founder's Playbook: Building an AI-Native Startup," an Anthropic guide, ends its product-market fit diagnostic for the MVP (minimum viable product) stage with this instruction: "Let the answers determine whether you adjust, pivot, or return to the Idea stage." The answers in question are Claude's responses to the founder's three diagnostic questions. The guide recommends the diagnostic once three or more iteration cycles have produced no meaningful movement toward product-market fit benchmarks.